**Base URL from the environment, proxy from code?**

*Anthropic Python SDK. The host differs per CI job, and the proxy is fixed. What are my options?*

Set the host with the `ANTHROPIC_BASE_URL` environment variable or with the `base_url` constructor argument. The proxy goes on `DefaultHttpxClient`, the SDK's HTTP client class, which you pass as `http_client`:

```python
from anthropic import Anthropic, DefaultHttpxClient

client = Anthropic(
    base_url="http://my.test.server.example.com:8083",
    http_client=DefaultHttpxClient(
        proxy="http://my.test.proxy.example.com",
    ),
)
```

For your CI jobs, drop the `base_url` line and export `ANTHROPIC_BASE_URL` in each job. Watch for one interaction if you later add a custom transport: when `DefaultHttpxClient` receives both `proxy` and `transport`, requests travel through the proxy and the transport goes unused.